**Finding Expo help for Claude**

A freelance developer has taken on a small mobile app for a bakery chain. The app is written in React Native, and she uses Claude as she works. She wants help that spans the app's whole life: writing it, shipping it, moving it to newer versions and tracking down bugs. She would also prefer official skills.

The Claude plugin marketplace on claude.com lists a plugin named Expo. Its listing describes it as "Official Expo skills for building, deploying, upgrading, and debugging React Native apps with Expo." Those four activities match the stages she cares about, and the word "official" is the listing's own description of the skills. The page is at https://claude.com/marketplace/plugins/expo, and it carries an "Add to Claude" link that opens in a new tab.